**Linking the two calls of an MCP upload**

During a file upload Claude calls a connector's tool twice, and the server needs a way to know which upload request the second call belongs to. The link must cover the tool's name, its arguments, every target, and the ID of the signed-in user, along with a record that the server asked for an upload. It should not depend on the access token, which may differ by the second call. In the experimental MCP extension `io.modelcontextprotocol/files`, this link is the server-made string `requestState`, which Claude returns without modification.